**Full list of Claude model IDs that work with web search, please.**

Twenty model IDs support the web search tool, grouped here by family:

- **Fable:** `claude-fable-5-2`, `claude-fable-5-1`, `claude-fable-5`
- **Mythos:** `claude-mythos-5-2`, `claude-mythos-5-1`, `claude-mythos-5`, `claude-mythos-preview`
- **Opus:** `claude-opus-5-6`, `claude-opus-5-5`, `claude-opus-5`, `claude-opus-4-8`, `claude-opus-4-7`, `claude-opus-4-6`, `claude-opus-4-5-20251101`
- **Sonnet:** `claude-sonnet-5-6`, `claude-sonnet-5-5`, `claude-sonnet-5`, `claude-sonnet-4-6`
- **Haiku:** `claude-haiku-5-5`, `claude-haiku-4-5-20251001`

Supporting the tool is not the same as supporting dynamic filtering, the code-based trimming of results in `web_search_20260209` and later. That feature is limited to Claude 4.6 and later models and Claude Mythos Preview. For `claude-mythos-preview`, web search is supported on the Claude API, Claude Models on Google Cloud (Google managed) and Microsoft Foundry.